A tutoring product has an agent that reads a student's assignments from a school system and also looks up optional reference material. Whenever either connection fails, the developer's code throws the session away and builds a new one.

Claude Managed Agents (beta) leaves more room than that. When a Model Context Protocol (MCP) server is unreachable or authentication fails, the session emits `session.error` and remains usable. The response is the developer's choice: block further interaction, trigger a credential rotation, or carry on without the affected server's tools.

Using the event's `mcp_server_name`, he might pause the lesson if the assignment server fails, rotate the credential after an `mcp_authentication_failed_error`, and simply continue if only the reference server is down. The platform tries the connection again the next time the session moves from `session.status_idle` to `session.status_running`, so the existing session gets another attempt.